A security researcher reported a critical vulnerability in the upcoming Model Context Protocol (MCP) specification during the last month before release. She knows that late changes are voted on and recorded, and she worries that the record will expose the flaw while it is still under embargo.

SEP-3398, the MCP process proposal accepted 2026-10-14, covers this for changes made during hard freeze, the period starting 1 month before release when each change needs a full Core Maintainer vote. Security-sensitive details go through MCP's existing security reporting and disclosure process, described at https://modelcontextprotocol.io/community/security. While an embargo is in force, the record of the decision and its validation is kept in the restricted channel. It is not kept private permanently: it is published once disclosure permits.